**We run a staging environment and a production environment on our self-hosted Claude Managed Agents server. Can one worker key cover both queues?**

An environment key is scoped to a single environment. It authenticates access to that environment's work queue and to that environment's sessions, so a staging key covers staging only, and workers serving production need production's key. The holders of an environment key are your workers that poll the server, meaning an `ant beta:worker` command or an SDK worker that takes work and runs the agent's shell and file tools in your sandboxes. The admin CLI, `cma-server-admin`, creates environments along with their environment keys. If staging and production are different trust levels for you, note that each trust level needs its own deployment.